**How to fix a Claude SSO/SCIM email mismatch in PingOne**

This procedure is for administrators of Claude Enterprise plans and Console organizations that provision seats with SCIM and sign people in through SAML or OIDC single sign-on (SSO) in PingOne. The goal is for both flows to send Claude the same email.

**Confirm the mismatch**

1. In PingOne Admin, go to Connections → Applications → [Claude app] → Attribute Mappings.
2. Find the attribute mapped to `emails[primary].value` or `email`, and note which PingOne user attribute feeds it.
3. Open the same app's SAML or OIDC tab and note the source of the `email` attribute or claim.
4. Compare the two. Different PingOne attributes confirm the mismatch.

**Align the mappings**

5. In Attribute Mappings, map the SCIM `emails[primary].value` to PingOne's Email Address attribute.
6. Map the SAML/OIDC `email` attribute or claim to Email Address as well.
7. Save the changes.

**Re-sync in full**

8. In the app's provisioning settings, trigger a full provisioning cycle. An incremental sync will not update existing records after a mapping change. Forcing a complete re-push may require disabling and re-enabling provisioning.
9. Wait until the updated emails appear in the provisioning logs before asking anyone to retry login.

**Verify**

10. Check a sample of provisioned people and confirm that the email in the provisioning log matches the format that SSO sends.
11. Have an affected person clear browser cookies for claude.ai and log in via SSO.
12. Confirm that people are not creating free accounts.

If SCIM shows the updated email and a person still cannot log in, look for rogue free orgs (created by mistake during the mismatch) or ghost accounts (seats under the wrong email), then clear cookies and retry.